**Explicit subject list (Claude Tag gateway)**

An explicit subject list makes a Claude Tag gateway, the service you run between Claude and your internal systems, accept only the agents you name. An agent is Claude's identity in one Slack channel, and you can copy a channel's subject from its **Advanced** tab. The list needs updating whenever an agent ID changes. IDs change when a Slack channel is deleted and recreated, and they can change when a channel is shared with another workspace in your Enterprise Grid or stops being shared.